**Q: If a fix gets a high effort score in the Engineering plugin's tech-debt skill, that pushes it up the list, since big problems matter more. Right?**

It works the other way. Effort is inverted in the tech-debt skill, so lower effort means higher priority. The skill, part of the Engineering plugin in Anthropic's knowledge-work-plugins repository, scores each debt item from 1 to 5 on three factors:

- **Impact**: how much does the item slow the team down?
- **Risk**: what happens if it isn't fixed?
- **Effort**: how hard is the fix?

How much a problem matters is captured by Impact and Risk, and higher scores there raise an item's priority. Effort measures only the difficulty of the fix, so of two items with equal Impact and Risk, the easier one ranks higher.